**Q: My understanding is that Claude for Manufacturing skills don't care which vendor's ERP or maintenance system we have, only whether it's marked connected. Is that so?**

That is correct: a skill reads the state on a system's line in the profile's `### Systems` section, not the vendor name. "CMMS connector live" means the CMMS (maintenance system) line says `live (custom)`, whichever CMMS it is. "ERP live" means the ERP line says `live (supported)`, whether it names Oracle NetSuite or Infor M3. One more marker can appear: a system whose connector options were deferred at onboarding Step 12 says `connector options not reviewed`.